The Zoom plugin is a Claude plugin for planning, building and debugging Zoom integrations. It lives in the `partner-built/zoom-plugin` directory of the GitHub repository anthropics/knowledge-work-plugins. Among its skills is `video-sdk`, which contains a Windows troubleshooting guide called `windows-message-loop.md`. That guide explains why callbacks from the Zoom Video SDK, such as `onSessionJoin` and `onUserJoin`, fail to fire in a Windows application and how to fix the problem.